`cma-server-admin login`, the terminal login command for a self-hosted Claude Managed Agents server, places a rule on the server URL that it receives. The URL must use `https://`, with one exception: `http://` is allowed to `localhost`, `127.0.0.1`, or `::1`. A valid call looks like this:

```bash
./cma-server-admin login https://cma.example.com
```

Adding `-h` to the `login` command prints the other flags that it accepts.